**Q: My board has no battery gauge. I believe I can just leave those fields out when the Claude desktop app asks for status. Am I right?**

You are: in the Hardware Buddy BLE Protocol, a device can omit fields it doesn't have. The Claude desktop app polls `{"cmd":"status"}` every couple of seconds to populate the Hardware Buddy window's stats panel. A full reply looks like this:

```json
{
  "ack": "status",
  "ok": true,
  "data": {
    "name": "Clawd",
    "sec": true,
    "bat": { "pct": 87, "mV": 4012, "mA": -120, "usb": true },
    "sys": { "up": 8412, "heap": 84200 },
    "stats": { "appr": 42, "deny": 3, "vel": 8, "nap": 12, "lvl": 5 }
  }
}
```

For devices that do report battery data, a negative `bat.mA` means charging.